**Our Python code builds its self-hosted Claude Managed Agents worker with `client.beta.environments.work.worker()`. Must I rewrite it around the class to change memory syncing?**

No rewrite is needed. In the Python SDK, both memory options, `memory_sync_interval` (seconds between syncs) and `memory_sync_deletions` (whether local removals reach the store), are accepted by the `client.beta.environments.work.worker()` factory as well as by the `EnvironmentWorker` constructor. The constructor form, syncing every 10 seconds and only logging would-be deletes, reads:

```python
EnvironmentWorker(
    client,
    environment_id=...,
    environment_key=...,
    workdir="/workspace",
    memory_sync_interval=10,
    memory_sync_deletions="log_only",
)
```

If teammates run workers in other languages, TypeScript puts the equivalents in the options object passed to `new EnvironmentWorker({...})`, and Go puts them in the `environments.EnvironmentWorkerOptions` struct.